**Q: I see `contentBlock`, `message` and `finalMessage` events on streams in the Anthropic TypeScript SDK. They all sound like "done." What's the actual difference?**

They mark completion at different levels on a `MessageStream`, the object returned by `anthropic.messages.stream()`.

`contentBlock` fires when one content block is done being streamed. It corresponds to the `content_block_stop` server-sent event (SSE) and passes a `ContentBlock`. `message` fires when a whole message is done being streamed. It corresponds to the `message_stop` SSE event and passes a `Message`. `finalMessage` fires for the final message, and currently it is equivalent to `message` but fires after it.

```ts
stream.on('contentBlock', (content) => console.log('block done', content));
stream.on('message', (message) => console.log('message done', message));
stream.on('finalMessage', (message) => console.log('final', message));
```